# Self-test: does the OpenAI SDK compatibility layer accept this request?

Each item describes a Chat Completions request sent to the Claude API with an official OpenAI SDK. Predict the outcome, then read the answer.

**1. `response_format` is set to `json_object`.**
Rejected with a 400 error, and `text` fares the same. Only `json_schema` together with `strict: true` is accepted.

**2. A `response_format` schema marks an array and an enum as `nullable`.**
Accepted. Although `nullable` is not part of JSON Schema, the layer allows it on arrays, enums, strings, numbers, and booleans.

**3. The schema places `nullable` next to a `$ref`.**
A 400 error. The keyword also fails on objects, alongside `anyOf` or `allOf`, and inside `allOf`.

**4. The schema carries a custom `x-order` keyword.**
The model decides. Claude 5.5 and earlier models are exempt from the rule; on the rest, a keyword outside JSON Schema brings a 400 error.

**5. `tool_choice` names one specific function.**
This forces a tool call, just as `"required"` does, and some models respond to a forced call with a 400 error. Setting `tool_choice` to `"auto"` is the replacement.

**6. A user message includes a `file` content part.**
A 400 error, because file inputs aren't supported.

**7. A user message includes an `input_audio` content part.**
Also a 400 error. The layer takes no audio input.